`max_uses_exceeded` signals a spent fetch budget in the Claude Messages API. It arrives as the error code inside a `web_fetch_tool_result`, the block that carries the outcome of a web fetch, once Claude has called the tool directly more often than the `max_uses` value in the tool definition permits. Success has no bearing on the tally: a fetch that fails uses one of the allowed calls just as a successful one does. Calls made from code execution are reported another way, by ending the code execution run with an error.